Rania leads a small web team whose frontend and backend keep disagreeing about what an issue record looks like, because each side wrote its own TypeScript interface. She wants an example of a spec that forbids this.

The Canopy build plan does. It is the file `prompts/canopy/BUILD_PLAN.md` in the GitHub repository anthropics/riv2025-long-horizon-coding-agent-demo, which was built for the AWS re:Invent 2025 demo and is now archived and unmaintained. The plan specifies Canopy, a JIRA-like project management app. Its file `shared/src/types.ts` opens with the rule:

```typescript
// shared/src/types.ts — ALL types derived from Zod schemas, NEVER manually defined
```

Zod schemas in the `shared/` package define the API contract, and every TypeScript type is derived from one of them. Frontend and backend both import those types, and the plan claims that this makes a contract mismatch impossible at compile time.